A site that asks for a client certificate gets none from Claude Desktop's built-in browser or preview panes unless it is listed, and those panes send no background requests to a declared host that no entry names. Once listed, it is handed the first matching certificate in the device's store without asking. The list is `builtinBrowserClientCertificateHosts` (string array, since 5.11492.0, none when unset) in Claude Desktop on 3P (third-party deployments). It must come from machine-wide device management and takes effect at the next start. The app displays but does not apply values from per-user Windows policy or the local configuration file, and disregards a bootstrap server's value.